The screen seems frozen. A developer monitoring an agent that sorts donations for a food bank went back to reread an earlier step, and since then no new lines have scrolled into view. She suspects a dropped connection and is about to restart.

No restart is needed. She is in the terminal view of `ant beta:sessions connect <session-id>`, the beta `ant` CLI command that loads the transcript of a Claude Managed Agents session and follows it live. PgUp and PgDn scroll through the transcript, and scrolling up pauses the live following. That pause is what she is seeing.

Pressing End resumes following. So the routine for checking an earlier step is PgUp to go back, PgDn to move forward again, and End to return to the live session.